A webcomic site wants written descriptions of its panels. The developer has already uploaded a panel with the Claude Platform Files API and holds the result in `image_file`, but isn't sure how to show it to Claude without sending the picture a second time.

The Messages API accepts the stored image by ID. The user message's `content` is a list of blocks: a text block with the question, and an `image` block whose `source` has type `"file"` and the `file_id`. In Python:

```python
response = client.messages.create(
    model="claude-opus-5-6",
    max_tokens=16000,
    messages=[{
        "role": "user",
        "content": [
            {"type": "text", "text": "What's in this image?"},
            {"type": "image", "source": {"type": "file", "file_id": image_file.id}},
        ],
    }],
)
```

The referenced content is billed as input tokens. The Files API needs SDK 0.124.0 or later, takes no beta header, and isn't available on Amazon Bedrock or Google Vertex AI.